Lumin, a Claude marketplace plugin for contracts, templates, e-signatures and PDFs, covers the steps that come after a signature request has gone out. With the plugin connected, Claude can check who has signed and who hasn't, and it can send reminders to signers. Claude can also download the signed copies, which come with their Certificate of Completion.